A labeled workbook that was blocked yesterday may pass today if Anthropic's label read was skipped, failed or never finished and the AI security server allows that outcome. In Claude Enterprise Inference hooks, Microsoft Purview label reads belong to the beta file checks and can be paused, and a file can even be constructed to break the read. Denying the outcome closes that opening, at the price of occasionally refusing harmless files. The organization's rule must pick a side for the `sensitivity_labels.type` value involved, `not_checked`.